A week after submitting his Model Context Protocol (MCP) proposal, a freelance developer named Kwame has heard nothing. He has not mentioned anyone in the pull request, and he wonders whether to edit the status line himself to get attention.

What he is missing is a sponsor, a Core Maintainer or Maintainer who champions a SEP (an MCP proposal) through review. SEP-1850, accepted on 2025-11-28, has the author request one by tagging potential sponsors from the Maintainers list in MAINTAINERS.md in the specification repository. After that the author waits. When a sponsor agrees, the sponsor assigns themselves and updates the status to `Draft`. Kwame should look through the list, tag suitable maintainers in his pull request, and leave both the assignment and the status change to whoever accepts.